**Claude Security plugin: November 24, 2026 update**

The Claude Security plugin for Claude Code gained three capabilities, all in beta, according to Anthropic's changelog entry dated November 24, 2026. It can now triage a list of security findings that a user already has, analyze a repository's attack surface, and review pull requests in GitHub Actions. The entry is titled "Claude Security plugin triages findings" and is tagged Feature and Plugins.